**Q: Why does the hiring-screener skill insist on a timed schedule for someone's first day?**

The skill's onboarding reference, in Anthropic's Small Business plugin, says a bad first day is the most common cause of a hire not sticking and is entirely preventable. By its account the failure is almost always the same: the hire's access does not work and nobody knows what they should be doing. It therefore calls for a specific day-one schedule, and gives this example:

```
7:00  Ray - welcome, paperwork, walk the shop
8:00  Marcus - truck, tools, inventory
9:00  Ride along with Marcus, 3 service calls
3:00  Ray - questions, what week 1 looks like
```